"Report content" is the menu item for reporting a Home Screen widget that Claude made for an iPhone or iPad. It sits behind the "···" menu. To reach that menu, open the widget in Artifacts, or tap the widget on the Home Screen somewhere outside its buttons. Widgets made in a chat with Claude for iOS are a beta feature on the Pro, Max, and Ultra plans.